**Creating a missing contact while logging a call**

An attendee who has no HubSpot record gets one as part of logging the call, and the user hears about it first. After a lookup by email address comes back empty, the announcement in Anthropic's sample scenario reads: "Ben Rivera (ben.rivera@acme.com) isn't in HubSpot. Creating the contact and associating to the Acme Q2 Expansion deal." Four fields are filled on the new record: `email`, `firstname`, `lastname` and `company`, the last taken by inference from the domain of the email address. The record is linked to the deal. This procedure appears in the log-call example for crm-autopilot, a skill in the small-business plugin.